**Code execution tool: free hours and hourly rate**

The code execution tool on the Claude API gives each organization 1,550 free hours of usage per month. Past 1,550 hours, additional usage is billed at $0.05 USD per hour, per container, where a container is the sandbox that runs the code. These figures apply to time-based billing, used when a request includes neither `web_search_20260209` nor `web_fetch_20260209` (or later versions).